`executionIdentity` in Java and PHP, `ExecutionIdentity` in C# and Go, and `execution_identity` in Python all refer to one field on an agent in Claude Managed Agents on Amazon Bedrock (beta). Amazon Bedrock requires it when the agent is created. Its value names the IAM role under which the agent's sessions run, with one exception: a session can name another role and run as that role.